**How do I take back access I gave Claude to an app?**

*I linked a service to Claude for one project that's now finished. Is the connection permanent, or can I undo it?*

Nothing about it is permanent. Access granted to a connector, the link that lets Claude reach an outside tool, is revocable at any time, and there are two ways to do it.

From Claude's side, open Customize > Connectors in the left sidebar and disconnect the service. From the other side, use the security settings of the third-party service itself. If you'd like to narrow the access instead of ending it, you can toggle individual permissions on and off within each application's menu.